# One organization, several services: who shares the Claude Managed Agents rate limits

Picture a company where two groups build on Claude Managed Agents under the same organization. One group runs a customer-facing research assistant, and the other runs overnight data-cleanup jobs. Neither group gets an allowance of its own, because Managed Agents endpoints are rate-limited for each organization. The feature is in beta and uses the `managed-agents-2026-04-01` beta header.

The limits are counted in requests per minute, and there are two of them:

| Endpoint class | Requests per minute, per organization |
| --- | --- |
| Create | 300 |
| Read | 1,200 |

Reads get four times the room that creates do. Dividing each figure by 60 gives an average of 5 create requests and 20 read requests per second, which is a handy scale for a planning conversation, although the limits themselves are expressed per minute.

The organization-wide scope changes how the two groups should plan. If the cleanup jobs send 220 create requests in a given minute, 80 are left in that minute for the research assistant. The same subtraction applies on the read side: 900 read requests from one group leave 300 for the other. A capacity estimate therefore has to add up the traffic of every service in the organization, with creates and reads totaled separately.

Two further constraints sit alongside these endpoint limits. The organization's spend limits apply to Managed Agents usage, and so do its usage-tier rate limits. Both groups together could stay well below 300 creates and 1,200 reads per minute and still be bound by one of those, so the shared plan needs a line for each.